Deployment, security, governance, and global delivery are the four jobs that one Claude Marketplace product says it handles once a user has built something with Claude. The intended audience is broad: the listing says it suits someone who only has an idea as well as a professional developer. The product making this claim in its listing is Vercel.